An SEC-registered RIA (registered investment adviser) is governed by two sets of rules, according to the SEC compliance checklist in Anthropic's Claude for Financial Advisors plugin, a July 2026 snapshot. The first is Rule 206(4)-1, the Marketing Rule, which binds advisers that are registered or required to be registered with the SEC. The second is Section 206. A dual registrant, meaning a firm that is both an RIA and a broker-dealer, answers to both of those and also to FINRA 2210 and Reg BI.